**Case study: three identical prompts, seven points apart**

One hill-climb on a Claude-powered app shows how a carefully repeated eval can still mislead. Hill-climbing is the practice of changing an app, rerunning a fixed eval and repeating until the target stops moving.

**The setup.** The prompt under tuning was not scored directly. It generated an artifact, and the eval graded reads against that artifact. Memory stores, retrieval indexes and synthesized corpora all follow this pattern, and generating them is stochastic: the same prompt gives a different result each time.

**What the loop saw.** Rescoring a fixed build moved the train mean by roughly ±1.4. Every edit was compared against one baseline build.

**What it missed.** Three builds from the same prompt, with no change at all, spanned about 7 points. Against a spread of that size, the loop could not distinguish any of its edits from the default prompt.

**Why nothing flagged it.** When a variant is built once and every repetition reads that build, the repetitions and their confidence intervals capture scoring noise only. Build-to-build variation is drawn once per variant, so it stays hidden from every gate even when it is the larger source of noise.

**The check that exposes it.** Before round 1, leave the prompt untouched, regenerate the baseline artifact two or three times, and score each build by the same procedure. The range across these no-change rebuilds is the floor. A single edit's effect has to exceed that floor before it counts as an effect.